Two kinds of edit in the anthropics/healthcare plugin trigger schema checks under the contracts `verify` skill. After agent tool lists change, a real agent should be spawned with `claude --plugin-dir <plugin> -p "spawn subagent_type 'healthcare:documents-reader-cli' …" --allowedTools Agent`. After any tool's inputSchema on the documents server is modified, the command to run is:

```
bun test
```

The test file that catches schemas falling back to draft-07 is `servers/documents/test/schema.test.ts`.